**Ballpark cost per dev for Claude Code at a company?**

Across enterprise deployments, Claude Code averages about $13 per developer for each active day. On a monthly basis, the average falls between $150 and $250 per developer. The high end is fairly contained too: for 90% of users, the cost stays under $30 per active day.

Treat these numbers as averages from enterprise deployments and not as a quote for your team. Claude Code bills on API token consumption, and an individual developer's spend varies widely with model choice, codebase size, and habits such as running multiple instances or automation.